When an organization has registered an external OIDC identity provider with the Claude API, that registration is called a federation issuer. Reading it back by its `fdis_...` ID is the job of Get Federation Issuer, a beta organization endpoint at `GET /v1/organizations/federation_issuers/{federation_issuer_id}`. What the endpoint sends back to describe the registered provider is an object of the type `BetaFederationIssuer`.